# Decision guide: which URL and credentials to use for List Dreams

List Dreams is a beta endpoint, `GET /v1/dreams`, that lists a workspace's dreams starting with the newest. The address and the authentication depend on where you reach Claude. The examples for all three platforms send `anthropic-version: 2026-10-21` and `anthropic-beta: dreaming-2026-04-21`. Those two headers and `anthropic-workspace-id` are the endpoint's optional headers.

**If you call the Claude API directly,** use `api.anthropic.com` with your API key as the bearer token:

```bash
curl https://api.anthropic.com/v1/dreams \
    -H 'anthropic-version: 2026-10-21' \
    -H 'anthropic-beta: dreaming-2026-04-21' \
    -H "Authorization: Bearer $ANTHROPIC_API_KEY"
```

**If you use Claude Platform on AWS,** the host includes your region and curl signs the request with your AWS keys. This example adds a session token and names the workspace in a header:

```bash
curl https://aws-external-anthropic.$AWS_REGION.api.aws/v1/dreams \
    -H 'anthropic-version: 2026-10-21' \
    -H 'anthropic-beta: dreaming-2026-04-21' \
    --aws-sigv4 "aws:amz:$AWS_REGION:aws-external-anthropic" \
    --user "$AWS_ACCESS_KEY_ID:$AWS_SECRET_ACCESS_KEY" \
    -H "x-amz-security-token: $AWS_SESSION_TOKEN" \
    -H "anthropic-workspace-id: $ANTHROPIC_AWS_WORKSPACE_ID"
```

**If you use Google Cloud (Anthropic managed),** the project and the workspace go in the path, and the bearer token comes from `gcloud`:

```bash
curl https://claude.googleapis.com/v1/projects/$ANTHROPIC_GOOGLE_CLOUD_PROJECT/locations/global/workspaces/$ANTHROPIC_GOOGLE_CLOUD_WORKSPACE_ID/invoke/v1/dreams \
    -H 'anthropic-version: 2026-10-21' \
    -H 'anthropic-beta: dreaming-2026-04-21' \
    -H "Authorization: Bearer $(gcloud auth application-default print-access-token)"
```

The workspace is handled differently in each example. The direct call sends no workspace ID, the AWS call puts it in `anthropic-workspace-id`, and the Google Cloud call places it in the URL before `/invoke/v1/dreams`.